**Cowork connectors announced February 24, 2026**

Connectors link Claude in Cowork to the tools where a team's work already lives. On February 24, 2026, Anthropic announced new ones from enterprise software providers, including Google Workspace (Calendar, Drive, Gmail), Docusign, Apollo, Clay, Outreach, Similarweb, MSCI, LegalZoom, FactSet, WordPress, and Harvey. Anthropic says connectors help people move faster across tools and are not meant to replace the expertise or software those people rely on.